A message typed on the home screen is off limits for protected health information (PHI) when Claude Desktop on third-party (3P), the deployment mode with an organization-configured inference provider, runs on Microsoft Foundry. Every such message launches a task, and a task is a Cowork session. Cowork is not a HIPAA Eligible Service through Microsoft Foundry, whether or not the HIPAA configuration is turned on. The feature that turns home-screen messages into tasks is Unified Claude, which is enabled by default.